`[PENDING]` markers, as opposed to `[PLACEHOLDER]` markers, in `~/.claude/plugins/config/claude-for-legal/product-legal/CLAUDE.md` identify fields left unanswered when a user stopped setup partway. Such a file opens with a comment:

```
<!-- SETUP PAUSED AT: [section name] — run /product-legal:cold-start-interview to resume -->
```

Saying "stop," "pause" or "let me come back to this" triggers the save. On the next run, the returning user is asked "Pick up where we left off, or start over?" and answered questions are not repeated. These instructions to Claude come from the cold-start-interview skill of `product-legal`, a plugin in Anthropic's claude-for-legal repository.